**Clock and session calls of the Claude Code `diff` mod**

The Claude Code `diff` mod, the plugin that opens a session's uncommitted changes in the `/diff` pane, uses two groups of calls on `$` for time and for the session. Its clock calls are `clock.after`, `clock.every` and `clock.now`. Its session calls are `session.cwd`, `session.id`, `session.messages` and `session.root`. The `$` object is the first argument of the mod's hook functions, written `($, e, next)`.